A client that sends an unknown `taskId` benefits from hearing about it at once instead of discovering the problem through later `tasks/get` polls. SEP-2663 (MCP Tasks Extension, created 2026-04-27; Final, kept as a historical record) therefore says servers SHOULD report clearly invalid requests as errors even on the two Model Context Protocol methods that otherwise return a bare acknowledgment, `tasks/update` and `tasks/cancel`. Their ack-only shape exists to skip synchronous task-state reads when a request succeeds, and suppressing errors detectable at request time was never its purpose.